Skipping a document during clinic setup is allowed, but it has a stated cost: `/ramp`, `/draft` and `/client-letter` will be thinner or will fall back to defaults. Claude records the gap in the clinic's practice profile so it can be filled later. A supervising attorney who does have the handbook, filing guides, local rules, intake forms, example case files, sample motions or sample client letters can paste them or share a file path instead of saying "skip for now." These options come from the cold-start-interview skill of the legal-clinic plugin in Anthropic's claude-for-legal repository.